**Q: Could someone show me a minimal Claude Code skill that teaches Claude our API conventions?**

Here is a complete `SKILL.md` for that purpose:

```yaml
---
name: api-conventions
description: API design patterns for this codebase
---

When writing API endpoints:
- Use RESTful naming conventions
- Return consistent error formats
- Include request validation
```

The YAML frontmatter between the `---` markers sets two fields. `name` is `api-conventions`, and `description` tells Claude when the skill is useful. The Markdown below lists three rules for endpoints. This is reference content: knowledge that Claude applies to the current work, as opposed to steps for a single action. It runs inline, so Claude can use the rules alongside your conversation.